To tell the Claude API which credential vault to return, the caller writes the vault's unique identifier into the URL, directly after `/v1/vaults/`. That identifier is a string, and it is the single value that the path of the beta Retrieve a Vault endpoint accepts. In the route template `GET /v1/vaults/{vault_id}`, this Claude Managed Agents path parameter is called `vault_id`.